**Q: We declare FIFO. My understanding is that the TRES analyzer skill checks a Cost Breakdown export to see that the oldest lots were really used first. Is that correct?**

That is correct. For the Cost Breakdown report (`COST_BREAKDOWN_RAW_TRANSACTIONS`), the `tres-report-analyzer` playbook in the TRES Finance plugin for Claude Code tells Claude to verify that lot ordering matches the declared method, and it spells out "FIFO = oldest lots consumed first".

This comes on top of everything in the Transaction Ledger analysis, such as transaction counts and the classification breakdown. Three more checks apply to the `raw_data` tab: counting disposal transactions that have lot detail, finding disposals with missing lot data, and counting cross-wallet lot consumption, meaning disposals that used lots acquired in a different wallet.